**The round marked as winner isn't the one with the biggest top-line number. Why?**

*I've run plenty of evals, but this is my first Claude eval hill-climbing loop, and the `best` entry surprised me.*

Look at `goal` in `_state.json`, the loop's state file. The `best` round is picked against that field, not blindly against the metric that the report shows as its headline. `goal` records three things agreed at the start: the metric or perf field being optimized, the direction to move it, and the metrics that must hold.

```json
"goal": {"target": "pass", "direction": "higher", "hold": ["cost_usd"]}
```

This example asks for a higher `pass` score while `cost_usd` holds. The target can also be a perf field such as cost or latency, in which case it differs from the headline quality metric.